**Fetching many reports at once and skipping the failures**

An intern at a research firm downloads filings one after another before handing them to Claude, and a single dead link breaks a later step of her script.

The Claude Cookbook recipe "Using Haiku as a sub-agent" downloads its PDFs concurrently in Python and drops failures before Claude Haiku 5.5 processes the files:

```python
def download_pdf(url, folder):
    response = requests.get(url, timeout=60)
    if response.status_code == 200:
        file_name = os.path.join(folder, url.split("/")[-1])
        with open(file_name, "wb") as file:
            file.write(response.content)
        return file_name
    else:
        print(f"Failed to download PDF from {url}")
        return None

with ThreadPoolExecutor() as executor:
    pdf_paths = list(executor.map(download_pdf, pdf_urls, [folder] * len(pdf_urls)))
pdf_paths = [path for path in pdf_paths if path is not None]
```

Here `pdf_urls` lists the links and `folder` is the save location. Any status other than 200 returns `None`, and the last line removes those entries from `pdf_paths`.